**What a custom `top_p` does to watermarking**

*Q: Years ago we tuned `top_p` for our summarizer and never revisited it. We now run Claude Sonnet 4.5 and want the summaries watermarked. Is the mark definitely lost, or definitely fine since we left the other settings alone?*

Neither is certain. On Claude Sonnet 4.5, a non-default value for any one of the sampling parameters `temperature`, `top_p`, or `top_k` means the output might not carry Anthropic's text watermark. Your tuned `top_p` is enough to put it in doubt, even with the other two untouched. Claude Opus 4.6, Claude Sonnet 4.6, Claude Opus 4.5, Claude Haiku 4.5, and Claude Opus 3 (model access on request) carry the same risk. Since you need the watermark, drop `top_p` and keep all three out of your requests.